Tomás, a data engineer, relies on a helper from a Claude Code plugin to inspect his pipelines. He is tired of approving its actions and wants to allow them in advance without moving the helper's file out of the plugin.

The helper is a plugin subagent, a specialized assistant that loads from an installed plugin. Setting `permissionMode` in its frontmatter won't work, because Claude Code ignores that field for plugin subagents. Tomás can instead add rules to `permissions.allow` in `settings.json` or `settings.local.json`.

The trade-off is reach. Rules in `permissions.allow` apply to the entire session, not only to the plugin subagent, so whatever he allows for the helper is allowed elsewhere in that session too. The alternative is to copy the agent file into `.claude/agents/` or `~/.claude/agents/`, where the `permissionMode` field is supported.